A timestamp or a note of the display state is the kind of metadata worth including when an application returns a screen capture to Claude. The picture itself travels as base64 data, in either JPEG or PNG format. If captures are large, compression can improve performance. Together these three practices (encode, add metadata, compress when large) describe how screenshots are prepared for the computer use tool on the Claude API.